**An `allowedMcpServers` example for the Enterprise Admin Console**

This `allowedMcpServers` list, entered in the JSON on the Enterprise Admin Console's **Claude Code** page, has two entries:

```json
{
  "allowManagedMcpServersOnly": true,
  "allowedMcpServers": [
    { "serverCommand": ["node", "/opt/example/mcp-server.js"] },
    { "serverUrl": "*" }
  ]
}
```

The `serverCommand` entry allows one local MCP server, identified by its exact command and arguments, even while **Allow local MCP servers** is off. The `serverUrl` entry of `*` allows every remote MCP server that the organization hasn't blocked. Once a developer who has that local server starts a new session, the server appears in `/mcp` in Claude Code.